Enterprise Frontier Safeguards (EFS) setup, for the beta on Claude Platform on AWS, is carried out in the Claude Console. You reach the Claude Console by opening it from the AWS Console. The work has three parts:

1. Add cloud resources, meaning your storage buckets and encryption keys.
2. Turn EFS on for a workspace.
3. Check the setup.